**Giving each check its own place in the order**

Critical validation is what an Agent Skill author most needs Claude to carry out during a complex operation, and clear steps prevent it from being skipped. Validating a field mapping, for example, can be a numbered step that comes before filling a PDF form, and verifying citations can be the step that ends a research summary. The general technique is to break a complex operation into clear, sequential steps, and a Skill written this way is said to use a workflow.